Nothing is spent on eval runs until the person has agreed, even for a trial of only a few conversations. Ahead of that first trial, called the probe, Claude names the eval it plans to use, names the two tasks it will try, and waits for a yes. This ask-first rule is the opening item under "Run the baseline" in Step 1 of the skill in Anthropic's single-agent-loop-kit repository.